A freelance video editor counted the passwords she juggled across her work tools and groaned at the thought of adding another each time she tried something new or hooked a tool up to Claude.

Sign in with Claude speaks to that complaint. Anthropic, which launched it in beta on December 16, 2026, describes the benefit for Claude users as one less login to manage. It holds in two situations: signing up for a new app, and connecting a plugin, which is the link between Claude and an app or tool. In both, the editor uses her Claude account where she would otherwise set up a separate login. The option appears where the developer has added Claude as a sign-in choice, either for a plugin or on the login page of an app or website.